**Q: My listener updates the spending data in the background, but I'd love for it to show a chart as well. Does the email-agent demo's design allow that, and will my existing listener results need rewriting?**

It allows it, and they won't. The UI State and Components Specification for the email-agent demo (anthropics/claude-agent-sdk-demos) adds one optional field to the TypeScript `ListenerResult`, intended for a listener (an event-triggered script) that wants to notify the user visually:

```typescript
interface ListenerResult {
  executed: boolean;
  reason: string;
  actions?: string[];
  components?: ComponentInstance[];
}
```

The existing `executed`, `reason` and `actions` fields stay as they were. Components are React components that render UI state in the chat interface. Each `ComponentInstance` has an `instanceId` (unique to this render), a `componentId` (the template, such as `spending_chart`) and a `stateId` (the UI state to bind to).